The Better Stack plugin for Claude is an observability plugin that connects Claude to Better Stack Uptime and Telemetry data. Among the tools on its Claude plugin marketplace page are `create_monitor`, `create_heartbeat`, `create_metric_expression`, `create_error_issue` and `create_release`. Each of these five names begins with `create_`, a prefix that also appears on other listed tools such as `create_dashboard` and `create_incident`.